`example_browser_provider` (Python), `example-browser-provider` (TypeScript) and `ExampleBrowser` are placeholder names for a made-up provider in Anthropic's examples for the beta SDK browser toolset.

```python
from example_browser_provider import ExampleBrowser  # made-up provider
```

```typescript
import { ExampleBrowser } from "example-browser-provider"; // made-up provider
```

In real code, swap both the package and the class for those of an actual provider of drivers (the code that operates the browser), and set them up the way that provider's docs describe.